Priya runs a small coaching business, and her booking app has to set up three kinds of Zoom calls: a group session that repeats every week, a public demo that people sign up for, and an always-available personal room. She wonders whether each needs its own code.

The meeting lifecycle example in the Zoom plugin's rest-api skill (partner-built/zoom-plugin in Anthropic's knowledge-work-plugins GitHub repository) covers these as three common patterns: a recurring meeting series, a meeting with registration, and a PMI (personal room) meeting. All three go through one helper, `createMeeting(accessToken, meetingData)`, which posts the object to `https://api.zoom.us/v2/users/me/meetings`. Only the meeting object differs:

```javascript
await createMeeting(accessToken, recurringMeeting);         // type: 8
await createMeeting(accessToken, meetingWithRegistration);  // type: 2
await createMeeting(accessToken, pmiMeeting);               // type: 3
```

Priya writes the helper once and builds three objects.